**`researcher` and `modeler` in the Pitch Agent template**

`researcher` and `modeler` are two of the leaf workers (subordinate agents) in the Pitch Agent managed-agent template from Anthropic's anthropics/financial-services repository. The `researcher` worker is equipped with the `Read` and `Grep` tools. The `modeler` worker has `Read` together with `Bash`, and its `Bash` is sandboxed. Each of the two can reach the CapIQ and Daloopa connectors, with read-only access in both cases.